**Standard-rate charges alongside committed capacity**

Standard pricing can still appear in a Claude organization's costs even when it has a capacity commitment. One cause is overflow: anything past the committed capacity is served at the standard tier and priced there. Another is web search, charged at its standard rate even on requests whose tokens are covered. Both rules belong to Priority Tier commitments and help explain figures in the Usage and Cost Analytics API (beta).